**Checklist for pulling a fair before/after from Claude's usage and cost reports?**

- Read both periods from the same API, with the same bucket width.
- Put both ends on bucket boundaries.
- Set `ending_at` at or before a `data_refreshed_at` value you have already seen.

Same-day comparisons split by what you're measuring. For tokens, a Console organization can query `usage_report/messages` with hourly buckets for both sides. For dollars, no legacy report contains today's figures. Get them from `/analytics/cost`, and wait until its `data_refreshed_at` covers both sides of the comparison. These reads confirm savings only where the traffic can be attributed to the workload you changed.